Two trials at the same institute ended up with very different oversight schedules, and a regulatory affairs associate wants to justify why the one she is writing needs more visits. According to the NIH/FDA clinical trial protocol template in Anthropic's clinical-trial-protocol skill, the type, frequency and extent of monitoring depend on a range of factors considered during the risk assessment. These include the complexity of the study design, the types of study endpoints, the clinical complexity of the study population, and geography. They also include the relative experience of the principal investigator (PI) and of the sponsor with that PI, electronic data capture, the relative safety of the study intervention, the stage of the study, and the quantity of data. She can work through these factors in her risk assessment and explain her monitoring choices by reference to them.